An advisor preparing for a client review asks Claude, through the Claude for Financial Advisors plugin, whether it can reach the files his firm keeps in Box. He knows Box is named in the plugin's list of document stores and expects that to settle the matter.

It does not. The plugin's file partials/connectors/storage-examples.md names Google Drive, Box, Dropbox and Microsoft 365, but it says the list shows "which stores exist, never which are connected." The file tells Claude that whether a store is connected in a session is settled only by looking for that store's tools. The rule runs in both directions: Claude should never report a store as connected, or as not connected, because it appears on the list. For this advisor, the answer about Box comes from checking whether Box's tools are present in the current session.